After a company all-hands webinar, several attendees complained about their connections. Tomasz, a network engineer, wants to pull per-participant connection quality summaries for both ordinary meetings and webinars, and he assumes one permission covers both.

The granular OAuth scopes reference in the Zoom plugin for Claude (`skills/oauth/references/granular-scopes.md` in anthropics/knowledge-work-plugins) shows otherwise. A granular scope is the permission string that an app requests for an API endpoint. Under QSS > Dashboards, meetings and webinars have separate scopes.

"List meeting participants QoS Summary" uses `dashboard:read:list_meeting_participants_qos:admin` or `dashboard:read:list_meeting_participants_qos:master`. "List webinar participants QoS Summary" uses `dashboard:read:list_webinar_participants_qos:admin` or `dashboard:read:list_webinar_participants_qos:master`.

Both endpoints list only `:admin` and `:master` forms, with no unsuffixed version. To report on both kinds of event, Tomasz requests one meeting scope and one webinar scope.